**Q: Our partners only ever read the first sheet. What does datapack-builder put there, and how long does it run?**

They will see the Executive Summary, which the datapack-builder skill in Anthropic's Investment Banking plugin defines as a one-page overview for busy executives. Tab 1 of the Excel data pack holds five things. It has a company overview of 2-3 sentences on the business model and 3-5 bullet points of key investment highlights. It also has a financial snapshot table showing Revenue, EBITDA and Growth for the last 3 years plus projections, a transaction overview if applicable, and key metrics displayed prominently. The skill asks Claude for a clean look with bold headers, minimal decoration and the critical numbers emphasized.